Translators at an agency query a terminology database through a chat tool built on Claude Sonnet 5.6. The developer labelled the remote tool server "Glossar Übersetzung (Haupt)" to match the internal wiki, and requests come back with a 400.

The label is the likely cause. With the MCP connector, the Claude API beta (`mcp-client-2025-11-20`) that lets Claude call tools on a remote MCP server, each entry in `mcp_servers` defines one connection: `"type": "url"`, the server's `url`, a `name` and an optional `authorization_token`. Names should be short and contain only ASCII letters, digits, hyphens and underscores. Other names can return a 400 on Claude Opus 5.6 and Claude Sonnet 5.6, and this one has spaces, parentheses and an umlaut.

```python
mcp_servers=[{"type": "url", "url": "https://example/sse",
              "name": "glossary_main", "authorization_token": token}],
tools=[{"type": "mcp_toolset", "mcp_server_name": "glossary_main"}],
```

In this Python fragment for `client.beta.messages.create(...)`, the toolset's `mcp_server_name` is renamed too, since it must match.